**List organization users as step one of a classic project cleanup**

List organization users supplies the user IDs needed to clear chats that block deletion of a classic project (`is_coordinated` is `false`) in the Claude Compliance API. The IDs are required because the chats list accepts `project_ids[]` only together with at least one `user_ids[]` value. With them, list the project's chats, delete each one, and resend the project delete:

```text
GET /v1/compliance/apps/chats?user_ids[]={user_id}&project_ids[]={project_id}
DELETE /v1/compliance/apps/chats/{claude_chat_id}
DELETE /v1/compliance/apps/projects/{project_id}
```